**How to iterate a Claude prompt against a failing eval**

Follow this procedure, taught in Claude Academy's Introduction to Evals course, when a model misses your accuracy floor (the minimum eval score you require) and before you pay for a bigger model.

**1. Read the failures.** Label each failed case with its kind of input and the output field it got wrong. When many failures share both labels, look for one cause, for example an instruction that the prompt left out.

**2. Choose fixes for unsupported answers.** These are answers that the document doesn't back up, also called hallucinations. Three basic options are letting the model say "I don't know", having it quote before answering, and having it cite back to the document. Two more are available. A verification pass sends a second request whose only job is to check the first request's answer. Restricting outside knowledge tells the model to rely on the document alone and leave out what it learned in training. Pick the options that match what step 1 found.

**3. Write the changes into the prompt.** If an edit alters the shape of the response, update the code that reads it.

**4. Rerun.** Keep the cases and the models the same as in the first run.

**5. Check every column, then decide on an upgrade.** Compare all result columns across the old and new runs, including those you weren't trying to fix, since helping one kind of case can harm another. You want fewer unsupported answers and no correct answer turned wrong. Repeat this check after every prompt change.